**Environment (Claude Managed Agents)**

An Environment in Claude Managed Agents, Anthropic's hosted agent harness, defines where sessions run. It is created once and then referenced by many sessions. Sharing an Environment does not mean sharing a machine: every session receives its own fresh, isolated container, and no filesystem is shared between them. The `config.type` field takes one of two values. `cloud` means an Anthropic-managed sandbox, and `self_hosted` means your own infrastructure, connected through `ant beta:worker`. Environments carry no version numbers, so a team that mutates one should keep its own log of the changes.